A coding agent routes simple turns to a second Claude model. Worried that this model will reject reasoning written by the first, the developer adds a cleanup step that filters history on `type == "thinking"` whenever the route changes. Later requests begin reporting `predecessor_missing`.

That filter should go. With preserved thinking on the Claude API, a block's `signature` records the thinking block that came before it, and `predecessor_missing` is the break reported when a block is removed from the middle of that chain. Stripping thinking on a switch is an edit made by the harness and can trigger exactly this.

The cleanup also solves no problem: as of 2026-09-03, a block that the current model cannot read is dropped by the API, and the switch does not fail the request. Never strip thinking on a model switch; send the same `messages` to every model, omitting only `role: "system"` messages for a model that rejects them.